**Does one verb in a prompt really matter?**

*Skeptical here. A reviewer flagged "think carefully about the tradeoffs" in my Claude Opus 4.5 prompt. Thinking is disabled on that request, so surely the word is harmless?*

Disabled thinking is exactly the case your reviewer has in mind. With thinking off, Claude Opus 4.5 is particularly sensitive to the word "think" and its variants. Alternatives worth trying are "consider," "evaluate," and "reason through." Your line could become:

```text
Evaluate the tradeoffs carefully, then put your final answer in <answer> tags.
```

That version still asks for chain-of-thought, meaning Claude works through the problem before answering, and the tags let you extract the result. The advice is specific to Claude Opus 4.5 running without thinking.